Every Monday, QA lead Oskar asks testers to copy the same instruction from a shared note into Claude Desktop before they start work on the test server. He would like the instruction to be waiting for them already.

The optional `q` parameter of a Claude Desktop SSH link does that. An SSH link is a `claude://code/new` link that opens the page for starting a new Claude Code session on a remote host, and `q` holds URL-encoded text for the prompt box:

```text
claude://code/new?ssh_host=qa.example.com&q=Summarize%20the%20weekend%20test%20failures
```

Desktop fills in the prompt but doesn't send it, so each tester reads it and sends it personally. Oskar should warn them of one effect: the link's text takes the place of anything they have typed and not yet sent. SSH links require Claude Desktop v2.110.0 or later.